**Q: A command starting with `cd build` went to the background in my agent, and I assumed the session was now in `build`. There's a `backgroundCwdHint` on the result. What is it telling me?**

It is telling you that the assumption is wrong. In the TypeScript Agent SDK, `backgroundCwdHint` is an optional string on `BashOutput`, the result type of the `Bash` tool. It is set when a backgrounded command contained a directory-change builtin such as `cd`, `pushd`, `popd`, or `chdir`, and it notes that the session working directory didn't change.

In your case, the session is still in the directory it was in before that command. The field requires Claude Code v2.1.210 or later.